Reuse of the conversation collapses whenever a tax-season spreadsheet tutor switches a learner from quick answers to careful ones. The text of the prompt is unchanged; the app only adjusts how much Claude reasons.

In prompt caching on the Claude Messages API, that adjustment counts as a change, because the thinking configuration is rendered into the prompt. Switching thinking modes, or changing the budget in extended mode, invalidates cached message prefixes. It can invalidate cached system prompts and tools too. A different `output_config.effort` value can have the same effect.

To keep cache hits, the developer picks the thinking parameters and the effort value when a tutoring session begins and holds them steady across its turns. If a learner does need the switch midway, the developer should expect the next request to lose those reads, visible as a lower `cache_read_input_tokens` in the usage response.